A security engineer has written a Standards Track proposal for the Model Context Protocol (MCP) recommending ways to harden implementations internally. She tries to design a test for it and gets stuck, because a peer on the other end of the connection would see no difference.

That is the sign of an exemption. SEP-2484 (created 2026-03-27) requires conformance tests for Standards Track SEPs (MCP proposals) but exempts those with no observable protocol behavior. Its examples are:

- documentation-only clarifications of existing behavior
- schema annotations that do not change validation or runtime behavior
- security recommendations describing implementation hardening rather than wire-level requirements

Her proposal matches the third example and needs no conformance scenario. The qualifiers matter, however. If she added a wire-level requirement that a conformant peer could detect, the SEP would be in scope and would need a scenario and traceability file before `Final`.